A biostatistician is asked to review a draft trial plan that a physician colleague generated with Claude Code. He reads through dosing, randomization, blinding and withdrawal rules, then finds the document ends with nothing on assessments or statistics. He wonders whether something failed.

The colleague stopped after Step 3 (Intervention Details) of the clinical-trial-protocol skill in Anthropic's anthropics/healthcare repository, and that step does not finish the protocol. It generates only Sections 6-7, which cover the study intervention and its discontinuation. Step 4 completes the protocol by adding assessments, statistics and operational content.

The skill's example tracking file, `waypoints/02_protocol_metadata.json`, shows this state after Step 3 with `"step_4_status": "pending"`. The combined file `waypoints/02_protocol_draft.md` is created by Step 4's concatenation. The colleague should continue to Step 4, and even then the skill's README says generated protocols do not substitute for professional biostatistician review.